Two thousand US dollars in one day, measured at list prices, is the point where a self-hosted Claude Managed Agents server halts its session review checks. Those checks send sessions to Claude Haiku 5.5 through the server's inference provider, which charges for the calls. The $2,000 USD threshold that ends them is the daily spend limit of the risk detection feature.